During code review for a board game design assistant, a teammate raises a question. The change lets playtest simulations run for minutes while the chat with Claude Opus 5.5 continues, so where is the unfinished call remembered? He assumes the API must now be saving something extra.

The change uses async tools on the Messages API, where the application answers a slow call with a `tool_result` whose `status` is `"running"`. Without a message thread, async tools add no storage of their own. The API reads a call's state only from the conversation, and the application keeps track of which calls are running.

Async tools are eligible for zero data retention (ZDR), with restrictions that apply to Covered Models. The exception is a message thread, which isn't ZDR eligible. This assistant doesn't use one, so the feature itself stores nothing more.